Omar's mod sends a harmless line containing `~` to Claude Desktop's terminal, and it is refused. His organization is under HIPAA and has a `Read` deny rule that has nothing to do with his file.

Claude Code's `hipaa-default` mod refuses a `run_in_terminal` call as unread when it cannot match the call against the denies. Where a deny names `Bash`, `PowerShell`, `Read` or `Edit`, that happens on Windows, where the line cannot be parsed, and where a word is known only as it runs. Where a deny names `Read` or `Edit`, it also happens where the folder is not known (as with `tab_id`), where the line holds a `~` or a `$`, and where a path cannot be judged.

At a start where `--disallowedTools` does not count as managed, an entry of it that names a path is matched and makes nothing unread.